A QA engineer tests a noisy legacy inventory app with `claude-opus-4-8`. One click produced five alerts and two blocked navigations. She reported all seven events, yet the tab summary in the result shows none of them.

She is looking in the wrong part of the result. Her driver uses the beta browser toolset in Anthropic's Python and TypeScript SDKs and puts `BetaNavigationRefused` (a navigation its request hook blocked) and `BetaDialogDismissed` (a native dialog it dismissed) in `state_changes`. These two aren't API state changes, so the SDK reports them to Claude as text outside the `browser_state` block.

The text is condensed. All refused navigations share one line, which includes no URL. Each of the first three dismissed dialogs gets its own line, followed by a count of any others. For her click, Claude reads one refusal line, three dialog lines and a count of two more dialogs.